**True or false: five claims about the Anthropic C# SDK**

*1. Getting 128k output tokens requires an `output-128k-*` beta header.* False for Claude 4+ models, where that output length is native. Set `MaxTokens = 128000` on `client.Messages` and take the streaming path. Neither the header nor the beta namespace is involved.

*2. Listing every model means writing your own paging loop.* False. The page returned by the Models API has a `Paginate()` method that iterates across pages:

```csharp
var page = await client.Models.List();
await foreach (var m in page.Paginate()) { Console.WriteLine(m.ID); }
```

*3. A `claude-sonnet-5-6` request can list any model as its server-side refusal fallback.* False. A refusal fallback is the model that serves a declined request. In the array form (beta `server-side-fallback-2026-07-01`, documented only for the Claude API and Claude Models on Google Cloud (Anthropic managed)), `claude-sonnet-5-6` is limited to `claude-sonnet-5-5` and `claude-sonnet-5`. For `claude-sonnet-5-5`, the only permitted name is `claude-sonnet-5`.

*4. The client fallback handler keeps state per conversation.* True. `BetaRefusalFallbackHandler` is set in the client's `Handlers` on the remaining platforms, though a `claude-sonnet-5-5` request sending `between_tools` can't use it. Its state comes from `BetaFallbackState.Create()` and applies inside a `using` block:

```csharp
var fallbackState = BetaFallbackState.Create();
using (fallbackState.Use()) { /* this conversation's calls */ }
```

*5. C# developers can't use Managed Agents.* False. The SDK supports this beta product under `client.Beta`, through `client.Beta.Agents`, `client.Beta.Sessions`, `client.Beta.Environments` and related namespaces.